**Q: I've got `thinking: {"type": "enabled"}` with a token budget on my Claude API request. Which model should I pick so I can also force a tool call?**

Changing models won't help. That setting is manual extended thinking, and with it no Claude model lets you force a tool call. The supported `tool_choice` values are `{"type": "auto"}`, the default, and `{"type": "none"}`. Use `auto`, and say in the prompt when to use the tool:

```json
{
  "thinking": { "type": "enabled", "budget_tokens": 10000 },
  "tool_choice": { "type": "auto" }
}
```

Adaptive thinking (`"type": "adaptive"`) differs. It accepts forced tool use, except on Claude Fable 5.2 and 5.1, Mythos 5.2 and 5.1, Opus 5.6 and 5.5, and Sonnet 5.6 and 5.5. Where accepted, the forced call skips thinking, so the response has no `thinking` block.